No new `tools/tfcompat` row is required for an error moved from apply to plan, and none is required for a break that comes with a state migration. Those are the two allowed cases in reviews of the Anthropic Terraform provider. `tools/tfcompat` is the tool behind CI's `breaking-changes` job, and its mutation table rows show that a class of break is caught. The exemption for both cases is written in REVIEW.md of anthropics/terraform-provider-anthropic.